The `whiteboard_project_collaborator` scopes are Zoom's classic OAuth permissions for the people who collaborate on a whiteboard project. In the reference of the partner-built Zoom plugin for Claude, `whiteboard_project_collaborator:read` and `whiteboard_project_collaborator:read:admin` cover Get collaborators of a project. `whiteboard_project_collaborator:write` and `whiteboard_project_collaborator:write:admin` cover three APIs: Share a project to new users, Update project collaborators, and Remove the collaborator from a project.